**Q: When a child answers Amira, is Claude writing the reply live?**

A: No. Amira Learning uses what its Chief AI Scientist, Ran Liu, calls a closed-loop system: after each student turn, the Amira reading tutor selects from a curated set of dozens of possible responses. Those responses already exist, because they are "pre-generated and carefully reviewed offline using Claude," as Liu explained in Anthropic's case study. Liu said the design "enables dynamic and engaging interactions while maintaining strict control over educational quality and safety."